Claude for Word works inside the Word document that is open. In tracked changes mode, every edit it makes is a revision that the user can accept or reject in Word's native review pane. That suits a redline of a counterparty's draft: once the team agrees with the findings of a review, open the draft in Word and ask Claude for the edits there.